A person with no Claude account can learn two things from the sign-in page. Knowing the domain is enough to read its identity provider names whenever its users have two or more providers to choose from. Typing an email address also reveals whether it belongs to a provider's directory, if that provider is set to "Only people in its SCIM directory". Both disclosures come with split domains, the beta feature on Enterprise plans and Claude Platform for parent organizations enrolled in centralized management.